**The explanation I put in my JSON schema wrapper's `description` seems to do nothing on Claude. I'm using `response_format` with the OpenAI SDK. What am I missing?**

Placement. Claude's OpenAI SDK compatibility layer ignores `response_format.json_schema.description`. Move that text into a `description` inside `schema` itself.

While you're editing, confirm the rest of the field. The layer accepts only one form of `response_format`: `json_schema` with `strict: true`. Anything else, `json_object` and `text` included, returns a 400 error. The schema must also respect the JSON Schema limitations of Claude's structured outputs feature. If a response ends with `finish_reason: "length"`, its JSON may be cut short or absent, so discard it and resend with a higher `max_tokens` or `max_completion_tokens`. If it ends that way again, stop resending.